A video-rendering service gives its agent async tools, whose calls the service's own client has to answer. The client crashed mid-run, reconnected, and caught up on everything it had missed, yet one call made before the crash never got a reply.

Reconnecting to a Claude Managed Agents session (beta) normally takes three steps: open a new stream, list the full event history to seed a set of seen event IDs, and read the live stream while skipping those IDs. A session with async tools needs one more step. The client must also answer the calls in the history that are still waiting for its answer.

In Python, the history comes from `client.beta.sessions.events.list(session.id)`. Collecting IDs from it only marks those events as seen, so the developer also has to go through it for unanswered calls and respond to each.